**Am I right that Deepgram's different teams shared one foundation for their Claude workflows instead of each building a separate one?**

That is what Anthropic's case study on Deepgram describes. The company's Claude workflows ran on the same skills and MCP infrastructure, and the study says this expanded Deepgram's capacity to build and support its voice AI products across engineering, research, and customer support. A skill, at Deepgram, was a reusable solution saved as a `SKILL.md` file in the shared `deepgram/agents` repository, where the whole company could use and improve it. MCP is the Model Context Protocol, over which Claude Code connected to systems that Deepgram's engineers already worked in, from Slack and Asana to GitHub and Grafana.